# Where Claude Desktop finds its third-party configuration

An administrator who deploys Claude Desktop on an organization's own inference provider can place settings in managed locations, which device management controls, while the app keeps locally authored settings in a folder named `configLibrary`. Each operating system has its own paths.

**macOS** has three locations, listed from highest precedence to lowest:

1. Machine profile: `/Library/Managed Preferences/com.anthropic.claudefordesktop.plist`
2. User profile: `/Library/Managed Preferences/<user>/com.anthropic.claudefordesktop.plist`
3. Local user configuration: `~/Library/Application Support/Claude-3p/configLibrary/`

**Windows** follows the same three-level pattern, with the registry holding the managed levels:

1. Machine policy: `HKLM\SOFTWARE\Policies\Claude`
2. User policy: `HKCU\SOFTWARE\Policies\Claude`
3. Local user configuration: `%LOCALAPPDATA%\Claude-3p\configLibrary\`

A Group Policy Object or an Intune configuration profile is what writes to the two registry policy paths. The app does not merge them: once machine policy is present, user policy is ignored.

**Linux** has its managed location at `/etc/claude-desktop/managed-settings.json`. Placing the file there is part of the job; the administrator also has to give it the correct ownership and permissions.

Two managed levels on macOS and Windows are not an invitation to divide a configuration between them. All the managed keys for one device belong in one location, and the machine location is the preferred one.

The local level stops mattering once management takes over. If a managed source sets any key outside the group called app-behavior keys, three things follow: the managed configuration takes effect, the in-app configuration window turns read-only, and the app ignores the values authored locally in `configLibrary/`.